Three tools with "Conf" in their names, `applyConf`, `searchConf` and `searchConfBatch`, appear together in one Claude marketplace connector's tool list. The same list also carries `getEditorApiReference` and `screenshotNode`. A reader who encounters these five identifiers is looking at the Jitter connector, which gives Claude access to a user's files in Jitter, a motion design platform.